A fund's treasurer arrives each morning to the same questions. Why did the margin number change since yesterday? Which broker offers better financing terms? How much is held where? She also owes the firm a written update on cash each day.

Anthropic's guide "The AI investment firm" describes Claude handling four treasury tasks that match these questions. Claude explains day-over-day margin moves. It compares financing terms across brokers. It tracks balances across banks, brokers, and wallets. And it drafts the daily cash note.

The note that Claude produces is a draft. The guide groups this treasury work in one use case with support for regulatory filings, where agents assemble the data and draft a comparison with the prior filing for the preparer.